Step 0 of an eval-driven Claude cost-reduction search is a caching health check, which confirms that prompt caching is working. It opens a fixed sequence of levers that are worked in order. Every lever holds its position for the same reason: if it were run later, the steps in between would be corrupted or wasted. The search uses an eval, a measure of output quality, to cut cost at equal-or-better quality.